Seven, eleven, and thirteen are the numbers of Claude models that can browse webpages via the Messages API on Microsoft Foundry (hosted on Azure), Claude Platform on AWS, and Amazon Bedrock (bedrock-runtime), in that order. Because the lists differ, support on one platform is no guarantee for another: Claude Fable 5.1 is on both AWS lists but not the Azure-hosted one. Check the model against the target platform before declaring the browser use tool, `browser_toolset_20260801`.